**The `env` block for Claude Code background agents**

The `env` block of `~/.claude/settings.json`, or of managed settings, is where proxy, CA, and mutual TLS (mTLS) variables belong when Claude Code background agents need them. Examples are `HTTPS_PROXY`, `NO_PROXY`, `NODE_EXTRA_CA_CERTS`, `CLAUDE_CODE_CLIENT_CERT`, and `CLAUDE_CODE_CLIENT_KEY`. Use it in place of shell exports, since background agents run under a shared supervisor process, not in your terminal. Settings are the only configuration that reaches every background session on every machine.